**Q: I believe that deleting and recreating an excluded file in my Windows profile can't make it readable to srt's sandbox. Is that so, and are there gaps?**

It is so. In Anthropic Sandbox Runtime's Windows profile grant (alpha), no path that the exclusion list matches ever sits beneath a directory granted whole. An excluded file or directory that is deleted and created again, or replaced by a rename, therefore does not become readable. The limit is depth: the list matches what it names and nothing deeper. Its embedded browser rules cover `EBWebView` and `<exe>.WebView2\EBWebView` directly in an application's directory under `%LOCALAPPDATA%\Programs` and `WinGet\Packages`. The nested `Programs\Vendor\App\EBWebView` is not matched, and it is readable if `Programs\Vendor\App` is granted whole.